**A sandbox says which customer it works for: ignore the claim**

A message arrives from an agent sandbox naming a customer and asking for that customer's access token. Your back end must not act on the name. Under the Linked billing rules for sandboxed agents (Claude Platform OAuth, a Beta Service), nothing the sandbox sends may determine the customer it serves, and a sandbox receives only that one customer's token. Look the customer up from something that identifies the sandbox itself, such as its pod identity.